# Glossary: Live Previews for Subagents in Claude Managed Agents

These terms describe how a client watches subagent text appear in a multiagent session of Claude Managed Agents (beta).

**Thread.** A context-isolated event stream belonging to one agent. The primary thread is the coordinator's and is the session-level stream; subagents run in child threads.

**Live preview.** Text delivered in fragments, called deltas, while the model is still generating. Plain assistant text is the only content previewed.

**`event_deltas[]`.** The query parameter that opts a stream into previews. Per-thread streams take it in the same form as the session-level stream:

```
GET /v1/sessions/{sid}/threads/{tid}/stream?event_deltas%5B%5D=agent.message
```

**Thread scope.** The rule that a thread's previews travel on that thread's stream and nowhere else. Child deltas are never cross-posted to the session-level stream, whatever is passed to it, so following a subagent live means connecting to its own stream.

**Accumulator.** The client-side buffer that joins deltas into text. Keep one for every open connection.

**Exit condition.** The event on which the client leaves a thread's read loop: `session.thread_status_idle`.

**Report.** A subagent's reply to its coordinator. It is carried by `agent.thread_message_sent`, an event that has no preview.

**Report-only worker.** A subagent whose sole output is its report. Its stream yields zero deltas even when the opt-in is correct and the thread id is the right one, because nothing it produces is previewable.

**Write-then-report prompt.** The remedy for a report-only worker. The subagent's prompt instructs it to state the answer as a plain assistant message in its own thread first, which previews can show, and to report to the coordinator only after that.